Editors at a subtitle-translation service grade the agent's output, and each grade is filed under the model ID copied from the agent's configuration. The developer suspects that a few rows are filed under the wrong model.

That can happen in self-hosted Claude Managed Agents on the `anthropic` provider. When a safety classifier declines a request, model fallback lets a different Claude model, chosen by Anthropic, write the answer. It is on by default, except for agents that pin a region. Listening for an event won't reveal it, because none is sent. The signal is on the session: retrieve it, and if a fallback model produced the latest reply, the session shows that model's ID where the agent's own would be. Since this reflects the latest reply, the service should retrieve the session after each turn and file the grade under the ID it finds.